**Q: I typed `console.anthropic.com` like I always do and landed on `platform.claude.com`. Is that legit, and do I need to fix all the links in our team wiki?**

It is legitimate. The Claude Console moved to `platform.claude.com` as part of the Claude brand consolidation, and since January 12, 2026, `console.anthropic.com` redirects there.

Your wiki links are fine. The redirect is automatic, so existing bookmarks and links to the old address keep working. For anything new you write, `platform.claude.com` is the Claude Console's current home. The documentation is on the same site, at `platform.claude.com/docs`, where it launched on November 19, 2025.